Turning the Compliance API off at a parent organization does not stop every call in every case. A specific set of endpoints continues to work for one type of organization under that parent, instead of returning the 400 `invalid_request_error` that says `Compliance API is not enabled for this organization`. The organization that gets this treatment is a linked Claude Console organization with Enterprise Frontier Safeguards.